# Annotated trace: three turns through the streaming tool runner

This trace follows a research assistant built on the `anthropic` Python SDK, version 1.1.0 or later. It creates its runner with `client.beta.messages.tool_runner(..., stream=True)` and mirrors the conversation, meaning it keeps its own copy in a list. Every pass of `for stream in runner` supplies the stream for a single turn. The code consumes that stream's events one at a time, then asks `stream.get_final_message()` for the assembled message.

**Turn 1, `stop_reason` is `tool_use`.** The assistant message goes into the list before anything else is decided. The stop reason shows that the turn continues, so the code calls `runner.generate_tool_call_response()`. The requested tool runs, the call returns the `tool_result` user turn that answers the assistant, and that turn is appended.

**Turn 2, `stop_reason` is `pause_turn`.** A server-side tool has hit its iteration limit. The steps repeat: read the message, append it, inspect the stop reason. This turn also continues, but a pause has no tool response, so the method gives back `None` and nothing further is stored. The runner resumes the paused turn on its own, a behavior that begins with release 1.1.0.

**Turn 3, `stop_reason` is `max_tokens`.** The closing text was cut short. The message is still appended, and then the check finds a value that is neither `tool_use` nor `pause_turn`. The loop ends immediately. Calling `generate_tool_call_response()` here would be a mistake, because the method executes tools. The truncated text is simply the final message.

The list now holds, after the opening user message, an assistant turn, its tool results, a paused assistant turn and the final assistant turn.